**Our scheduled agent was supposed to run last night and I can't find any session for it. Where do I even look when there's no session?**

Look at the deployment runs. In Claude Managed Agents (beta header `managed-agents-2026-04-01`), every trigger attempt of a deployment writes a deployment run record with a `drun_` ID, whether it succeeded or not, so failures can be audited independently of sessions. A successful run carries the `session_id` it created, and you follow that session through the event stream or webhooks. A failed run has a null `session_id` and an `error` explaining why session creation was rejected:

```json
{
  "session_id": null,
  "error": {
    "type": "environment_archived_error",
    "message": "environment `env_01abc` is archived"
  }
}
```

Here `type` gives the category and `message` names the archived environment.